**If I don't pick a provider for the Claude Code base action, it uses Anthropic's API with a key, correct?**

Correct. The Anthropic API is the default provider of the Claude Code base action, the GitHub Action in the `base-action` directory of anthropics/claude-code-action. That provider requires an API key, and you pass the key through the input named `anthropic_api_key`. The other two supported providers work differently: AWS Bedrock uses OIDC authentication when `use_bedrock: true` is set, and Google Vertex AI uses OIDC authentication when `use_vertex: true` is set. With the default Anthropic API provider, the `anthropic_api_key` input is the one you need to supply.